**How a hook's use of `next` decides what happens**

In `first-mod`, an example mod for Claude Code v2.1.287 or later, each event handler's effect depends on how it uses `next`, the function that forwards the event `e`. The `session.start` and `tool.call` hooks forward `e` untouched, so the session starts and the tool runs normally; that is observing. The `command.run` hook skips `next` and supplies its own text; that is answering. The `ui.render` hook forwards an altered copy of `e`; that is rewriting.

```javascript
return next(e)                                              // observe
return { text: 'Tally text' }                               // answer
return next({ ...e, props: { ...e.props, suffix: '…' } })   // rewrite
```